**When streamed tool arguments contain `undefined`**

An argument like `"word_count": undefined` is not valid JSON, and Python code that parses Claude's streamed tool arguments needs a way to carry on when it meets one. Wrapping the parse of the accumulated arguments in a `try` block provides that:

```python
try:
    parsed_args = json.loads(chunk.snapshot)
except json.JSONDecodeError:
    # Handle invalid JSON appropriately
    print("Received invalid JSON, continuing...")
```

This guard is needed when the Claude API's JSON validation has been disabled, which is what enabling fine-grained tool calling does.